**Q: I run authorization servers, and I assumed DCR already solved unknown MCP clients. What was the objection to it?**

Dynamic Client Registration (DCR) does allow just-in-time registration, where a client sends its metadata to a register endpoint on the authorization server, but it puts a burden on the server. SEP-991, the Model Context Protocol (MCP) proposal created 2025-07-07, lists three drawbacks. Servers have to manage unbounded databases, they have to handle expiration, and they have to trust metadata that the client asserts about itself. The authors proposed Client ID Metadata Documents, in which an HTTPS URL serves as the client ID and points to JSON metadata, as a better default for clients and servers with no prior relationship. SEP-991 is a historical record; the current MCP specification is authoritative.